**How to opt in to cache diagnostics in a multi-turn conversation**

Cache diagnostics is a Claude API feature for finding out why a prompt cache missed. It takes consecutive requests, compares them, and locates the place where the prompt prefix (the beginning part of the prompt) diverged. In a long prompt, that replaces guesswork about what changed between one request and the next. These steps follow Anthropic's instructions for using it.

1. **Add the `diagnostics` object to the Messages request.** Including this object is how a developer opts in.
2. **On the first turn, set `previous_message_id` to `null`.** The first request of the conversation should carry the `diagnostics` object too, with this null value.
3. **Keep sending the object on every turn.** Each later Messages request in the conversation should include `diagnostics` as well.

The reason for steps 2 and 3 is a storage rule. The Claude API stores a fingerprint only for requests that include the `diagnostics` object, so any request sent without the object leaves no fingerprint behind. A developer who starts adding the object only after noticing a cache miss has no fingerprints stored for the earlier turns, which is why the instruction covers the whole conversation from its first request.